**Q: The labels `agent-building`, `agent-complete` and `tests-failed` are hardcoded in the demo's `issue-poller.yml`. Those should become repository variables like everything else, shouldn't they?**

No. LEARNINGS.md in Anthropic's archived riv2025-long-horizon-coding-agent-demo repository acknowledges that those three label names are hardcoded strings, but it calls them intentional constants rather than deployment-specific values, so it lists no change for them.

The value in that workflow that does vary by deployment is the approver list, and it was already parameterized. The `poll-and-trigger` job correctly reads `AUTHORIZED_APPROVERS` from a GitHub Actions repository variable:

```yaml
${{ vars.AUTHORIZED_APPROVERS }}
```

Its value is a comma-separated list of GitHub usernames; the example given is `githubuser1,githubuser2`.